A nested trace from a library-catalog chatbot is open on a junior developer's screen. Some rows are indented under others, each has a label he does not recognize, and clicking a row reveals a list of key-value details. He has started a glossary by guessing from samples.

Each row is a span, one unit of work in an OpenTelemetry trace. On Claude Platform, spans have names, parent and child spans, and attributes. The labels he sees are the names, the indentation reflects parents and children, and the key-value details are the attributes.

Guessing is unnecessary, because the span reference at `https://platform.claude.com/docs/en/api/opentelemetry/spans.md` lists all three. He can look up a span by its name, see which spans are its parent and children, and read the attributes of that particular span.